**Which Claude API cost optimization to try first**

A team that has a working agent and a baseline eval, and wants lower Claude API spend without risking the quality of the output, should look for a saving that leaves results intact. Multi-turn conversations offer one, because a stable system prompt and tool schemas are resent on every turn and can be read back cheaply. For this reason the Claude Cookbook's cost optimization guide of August 9, 2026 places model selection near the bottom of its checklist and usually begins with prompt caching.